Tomás is a data engineer who just loaded his Claude Code plugin, `my-plugin`, and ran `/mcp` to check that its database connection is listed. He called the connection `db` in the plugin's `.mcp.json`, and he isn't sure which entry in the list is his.

Claude Code gives every MCP server declared by a plugin a three-part name of the form `plugin:<plugin>:<server>`. An MCP server is what supplies Claude with tools from an outside system. For Tomás, the entry to look for in `/mcp` is:

```
plugin:my-plugin:db
```

The same form matters when he writes a hook, which is an action Claude Code runs automatically at a point in its lifecycle. An `mcp_tool` hook, the kind that makes an MCP tool call, names the plugin's server as `plugin:my-plugin:db` too.